**Hi all, still finding my way around here! I'm looking at a legacy project and wondering how far back you could hand an abort signal to a request with the Anthropic TypeScript SDK. What's the option even called?**

The option is named `signal`, and it is a request option, meaning a setting passed for an individual request. Client support for passing it arrived in version 0.5.5 of the Anthropic TypeScript SDK, released on 2023-07-13. A project on 0.5.4 or older predates it. One related change landed nine days later: version 0.5.8, released on 2023-07-22, made streaming requests throw an error immediately if the signal passed in was already aborted.